Where in the request does a conversation summary belong once Claude has written it? A developer of a board-game rules assistant hit this question while building the call that follows a long rules debate.

With on-demand compaction, in beta on the Claude API, the summary is a signed `compaction` block. Three things hold for every Messages request sent afterward: it includes the `compact-2026-09-04` beta header, it contains exactly one `compaction` block, and that block leads `messages`. One valid layout gives the block an `assistant` message to itself:

```json
{
  "model": "claude-opus-5-6",
  "max_tokens": 2048,
  "messages": [
    {
      "role": "assistant",
      "content": [{"type": "compaction", "content": "...", "signature": "..."}]
    },
    {"role": "user", "content": "Can I trade cards on my first turn?"}
  ]
}
```

The other layout makes the block the opening content block of the first message. That first message may have the role `user` or `assistant`, so the rules assistant can pick whichever suits its message builder.